Seven roles appear in a customer's AWS account, but the Terraform block that a developer at a bike-share analytics firm is reading creates only five. She wonders where the other two come from and whether a teardown treats them separately.

The customer holds its own bucket for Enterprise Frontier Safeguards (EFS) on Claude Platform. The EFS Amazon S3 Terraform setup file builds the five retained-data roles in one resource and the other two in a second resource. They are named `anthropic-efs-<role_digest>-transcripts` and `anthropic-efs-<role_digest>-review`, where `role_digest` is a local value in the file. The second resource declares:

```hcl
depends_on = [aws_s3_bucket_policy.retention, aws_iam_role.anthropic]
```

`aws_iam_role.anthropic` is the five-role resource, so a destroy of those five also removes the transcripts and review roles. The published copy is review-only; the customer runs just the **Connect storage** dialog box's file.